**My marketplace entry has a different name than my plugin's `plugin.json`. Could that stop Claude Code from offering an older tagged release?**

Yes, it could. When a user's Claude Code version is outside your newest release's `engines` range, Claude Code looks up tags by the marketplace entry's name. Give the entry in `.claude-plugin/marketplace.json` the same `name` as `plugin.json`. If `plugin.json` says `deploy-helper`, the entry should read:

```json
{ "name": "deploy-helper", "source": "./" }
```

The tags that `claude plugin tag` creates follow the form `{name}--v{version}`, so the name is part of each tag. This lookup covers `github`, `url`, `git-subdir`, and relative-path sources, and users need Claude Code v2.1.323 or later to get an earlier compatible release.